**What kinds of legal work is Claude actually meant to help with? I'm scoping a product for an in-house legal team and want to know where to aim.**

Aim at legal summarization. With Claude, that covers three activities: summarizing legal documents, extracting key information from them and speeding up legal research. Those activities streamline three areas of work that an in-house team will recognize: the review of contracts, litigation prep and regulatory work. The goal in each is to save time and ensure accuracy in legal processes. A sensible first step is to list which of those three areas consumes the most staff hours, then decide whether the product needs summaries, extracted information, research help or a combination.